**Q: I've extracted the Zoom Linux Meeting SDK. A colleague says copying the files isn't enough and I also have to make a symlink by hand. True?**

Your colleague is right. In the demo layout from the Linux Meeting SDK guide in the Zoom plugin for Claude, headers go from `h/` to `demo/include/h/`. The `lib*.so` files and the `qt_libs` folder go to `demo/lib/zoom_meeting_sdk/`, and the translation JSON file goes to that folder's `json/` subfolder. The guide then marks a symlink named `libmeetingsdk.so.1`, pointing to `libmeetingsdk.so`, as required:

```bash
cp -r h/* demo/include/h/
cp lib*.so demo/lib/zoom_meeting_sdk/
cp -r qt_libs demo/lib/zoom_meeting_sdk/
cp translation.json demo/lib/zoom_meeting_sdk/json/

# Create required symlink
cd demo/lib/zoom_meeting_sdk/
ln -s libmeetingsdk.so libmeetingsdk.so.1
```